At a regional furniture retailer, the merchandising staff have never learned SQL, so every question about stock lands on Kwame, the company's only data analyst. He also spends much of his own week hand-writing throwaway queries just to test an idea.

A Text to SQL system built on Claude addresses both problems. Text to SQL means converting a question written in ordinary language into a SQL query. The first benefit is accessibility: non-technical users can query a database without knowing SQL syntax, which makes data easier to reach across an organization. The second is efficiency: data analysts and scientists like Kwame can quickly prototype queries by describing them in natural language. The Claude Cookbook guide "Text to SQL with Claude" walks through building such a system in Python, with `claude-sonnet-5-5` as the model.